**Choosing between a single agent, subagents and a workflow in Claude Code**

Three questions help decide how to run a task in Claude Code. Is it too large for one context window? Must the verification step be guaranteed by the structure of the run? Is the plan something to save and re-run? A yes to any of them can justify spending substantially more tokens than a single-agent session would need. The option that fits those cases is a dynamic workflow, in which a script written by Claude spawns and coordinates the subagents.